**Saying yes to one change only**

Ingrid, a wedding photographer, asks Claude to shift a venue walkthrough to Saturday using the Google Calendar connector, which lets Claude add, change, or delete events. Claude stops and asks for approval. She hesitates, unsure whether agreeing now means that Claude will edit her bookings freely from here on.

**Allow once** is the choice for this case. Ingrid reads the request, confirms that it names the right event and time, and selects **Allow once**. That approves this change only, and Claude asks again next time. It differs from **Always allow** in the connector's **Tool permissions**, which lets Claude use a tool without asking until she selects **Needs approval** again. If the walkthrough has guests, Google Calendar can email them about the change unless she tells Claude not to notify them.